Gabriel maintains the operations dashboard at an architecture firm. Its document processing route sends everything to Claude Opus 5, so merely labeling an incoming file uses the same slow, costly model as answering an RFP (request for proposal).

In production, an app on the Claude API should route different tasks to different models inside the same endpoint instead of using one model for everything. Because the `model` parameter is set on each request, Gabriel can pick per task:

- Every incoming file gets classified with Claude Haiku 4.5 (`claude-haiku-4-5`), the fastest and lowest-cost tier.
- Client updates get drafted with Claude Sonnet 5 (`claude-sonnet-5`), which balances intelligence, speed and cost.
- Only RFP responses go to Claude Opus 5 (`claude-opus-5`), the most capable of the three and also the slowest and highest cost.

His dashboard keeps one queue and uses three models.